**Q: We already have a playbook and an escalation matrix written up. I assume I'll have to retype all of that into the privacy-legal setup chat?**

You shouldn't need to. The cold-start-interview skill of privacy-legal, in the anthropics/claude-for-legal repository, tells Claude to assume that such answers already exist somewhere in writing. Its examples are a company description, playbook, escalation matrix, style guide, handbook, jurisdiction list and matter portfolio. For these, Claude is instructed to prompt for a link or a paste before asking you to type from memory.

The default ask for anything longer than a sentence is "Paste a link or a doc, or give me the short version." The skill treats making people re-type what they have already written as a failure at the interviewer's first job.